Felix maintains several Go services for a photo printing business, each pinned to a different SDK version. He is writing a shared error-handling package and wants to know the lowest version that includes each failure he plans to handle, from oversized images to workspace updates.

The Anthropic Go SDK (anthropic-sdk-go) added these error codes over three releases:

- `image_dimensions_too_large` came in version 2.13.0 (2026-11-20).
- `api_key_requester_unconfirmed`, for the Admin API, came in version 2.16.0 (2026-11-30).
- `user_profile_cleared`, for workspace updates, also came in version 2.16.0.
- `organization_url_fetch_disabled` came in version 2.18.0 (2026-12-03).

The upload service that only cares about image dimensions needs 2.13.0 or later, and the admin service needs 2.16.0. To cover all four codes, Felix sets the shared package's minimum at 2.18.0.